**Storing a GitHub PAT for a Claude Managed Agents user**

The simplest way to let an agent call the GitHub Copilot Model Context Protocol (MCP) server is to store a GitHub personal access token (PAT) in the user's vault as a static bearer token. The Python example reads the PAT from the environment and pairs it with the server URL under an existing `vault`. The auth type is `static_bearer`, and the method is `client.beta.vaults.credentials.create`.

```python
import os

GH_TOKEN = os.environ.get("GITHUB_TOKEN")
credential = client.beta.vaults.credentials.create(
    vault_id=vault.id,
    display_name="GitHub Copilot",
    auth={
        "type": "static_bearer",
        "mcp_server_url": "https://api.githubcopilot.com/mcp/",
        "token": GH_TOKEN,
    },
)
print(f"credential: {credential.id}")
```